**Q: I'm new to Claude Code and I'm using it on a remote machine over SSH. The browser sign-in never seems to get back to my terminal. How do I finish logging in?**

Paste the code into the terminal. The browser sign-in uses OAuth, and it involves a browser callback to localhost. In environments such as WSL2, SSH sessions or containers, that callback may be unable to reach localhost. Since Claude Code 2.1.126, the login command accepts the OAuth code pasted into the terminal in that situation:

```bash
claude auth login
```

Run the command, go through the browser sign-in, and paste the OAuth code into the terminal when the callback can't get through.